# Decision guide: app control or Claude's chat input?

An MCP App is an interactive interface that appears within Claude's conversational flow. Every interaction you design for one has two possible homes: the app's own UI or the chat input where the user writes to Claude.

**The test.** Ask whether the interaction requires language understanding or generates a response from Claude. If so, it goes through chat. If it is a direct UI action on content that the app already controls, handle it in the app.

**Keep it in the app when the user is:**

- Manipulating something directly with a slider, toggle, or selection
- Filtering or sorting data that is already displayed
- Expanding or collapsing a content section
- Confirming or executing a prepared action, such as "Mark complete," "Send," or "Save"
- Interacting with a visualization, such as hovering or clicking a data point

**Push it to the chat input when the user is:**

- Entering text or other freeform input
- Asking a follow-up question or requesting clarification
- Asking to modify, refine, or redo something
- Moving to a different context or topic
- Doing anything that benefits from Claude's interpretation

**Two close calls.** Pressing "Send" on a message that is already drafted executes a prepared action, so it belongs in the app. Asking for that message to be shorter is a request to refine, so it belongs in chat. Likewise, sorting a visible table by date is an app action, while asking why one row looks unusual is a chat question.

**How much to show.** Once an interaction belongs in the app, reveal its complexity only when users need it. The inline card might show a summary, and fullscreen mode can offer the detailed view.